**Q: I keep seeing AirOps mentioned alongside Claude. Is that something I can add, and what would it let me reach?**

Yes. AirOps appears as a plugin in the Claude marketplace on claude.com, where its listing carries an "Add to Claude" button and the tagline "Craft content that wins AI search". According to that listing, the plugin gives you access to three things from AirOps: your workspaces, your Brand Kits and your AEO analytics. The listing's own description reads "Access your workspaces, Brand Kits, and AEO analytics", and below it the plugin names twelve tools, among them `list_workspaces`, `get_brand_kit` and `query_analytics`.